The "report" button on shared Claude content is the in-product way to report something in a shared Claude conversation. It is applicable to all content within that conversation. Anthropic also offers a standalone reporting form with the same scope, so any content in a shared Claude conversation can be reported through either channel. Both are Anthropic's routes for seeking to block or remove content from shared Claude content.